# Worked example: fixing the starting model and aliases before a Claude Code upgrade

An administrator runs an LLM gateway that forwards Claude Code traffic to a model provider, and developers are pinned to a tested Claude Code version. A newer release is out. The goal is to adopt it while developers keep starting on `claude-sonnet-4-6` and keep reaching the same model when they pick `opus`.

**The risk.** Both choices are built into each Claude Code version. The model that a new session opens on by default can differ after an upgrade, and so can the model behind an alias like `opus` or `sonnet`. Neither change produces an error.

**Fixing the starting model.** The administrator sets one variable:

```bash
ANTHROPIC_DEFAULT_MODEL=claude-sonnet-4-6
```

`ANTHROPIC_DEFAULT_MODEL` determines which model new sessions begin with, and it holds that choice across releases. It requires Claude Code v2.1.236 or later, so the administrator confirms that developers' installed version meets that minimum.

**Fixing the alias.** The variable above covers the starting model. Aliases have their own family, `ANTHROPIC_DEFAULT_*_MODEL`, which sets what each alias resolves to. For `opus`, the administrator sets `ANTHROPIC_DEFAULT_OPUS_MODEL` to the model ID the team wants, shown here as a placeholder:

```bash
ANTHROPIC_DEFAULT_OPUS_MODEL=<model-id>
```

The gateway has to route both model names to an upstream model.

**Before lifting the pin.** Two tasks come ahead of the version change: reading the changelog entry for the new release, and running that release against the gateway. Once both are done, the administrator raises the pin.